**Q: Deep research is about the most demanding thing we ask of Claude. Surely I can skip testing lower effort levels for that one?**

Test them anyway. Hard work does not automatically need high effort, the Claude API setting (`output_config.effort`, on models that expose it) that scales thinking and tool-call depth. On one deep-research benchmark, the published scores were nearly level across `low`, `medium` and `high`, while cost per task climbed.

That result does not show that `low` is enough for you either. Only an effort sweep on your workload tells you whether more effort still buys accuracy. A sweep runs the same sample requests on the same model, identical except for the effort level, with each level in a separate session. Include a known hard case in the sample.